**Forcing text or base64 when automatic detection isn't wanted**

Most of the time a developer need not think about encoding when the `ant` CLI inlines a file into a Claude API request, because it works out the file type and turns binary files into base64 by itself. Sometimes a particular encoding has to be guaranteed. For base64, write the reference with `@data://`. For plain text, write it with `@file://`.